**Finding the store that Dreaming produced**

Seeing what Dreaming wrote for a Claude Managed Agent starts with the ID of the new memory store, since the job writes a fresh store. Listing its contents with the `ant` CLI takes one command:

```bash
ant beta:memory-stores:memories list --memory-store-id "$MEM_OUT"
```

The value for `$MEM_OUT` comes from the dream itself, identified by `$DREAM`:

```bash
ant beta:dreams retrieve --dream-id "$DREAM" --format json \
 | jq -r '.outputs[] | select(.type=="memory_store") | .memory_store_id'
```

That `jq` filter, used in Anthropic's "Agents that remember" workshop, reads `memory_store_id` from the `memory_store` entry of the dream's `outputs` array.